**Q: We have a very large Claude Data dashboard. Will the Compliance API export fail, or will it drop data? If it drops data, what goes first?**

It drops data and still returns `200`. When the Download Code Artifact Content endpoint exports a Claude Data dashboard (`claude_dashboards`) or a Claude Motion film (`claude_motion`) as a ZIP, the content file `files/_data.jsonl` is cut short at 30 MiB, at about 10,000 records or after a time limit. These limits can change.

For a dashboard, saved query results are cut first, then its saved rows. For a film, the list of media files is cut first, then its code and editors' changes. If records may be missing, the file is named `files/_data.partial.jsonl` and the `whole` field on its final `end` line is `false`.